**I hit `Ctrl+U` in Claude Code out of shell habit and my whole prompt vanished. What happened, and can I get it back?**

Press `Ctrl+Y` to restore it. Claude Code 2.1.111 changed `Ctrl+U` to clear the entire input buffer. Before that version, the shortcut deleted only to the start of the line, which is probably what you expected.

A second shortcut changed in the same release. `Ctrl+L` began forcing a full screen redraw in addition to clearing the prompt input.